**Context editing: two checks before relying on it**

Context editing works on the server: in a long Claude API conversation it clears older content so the model has less input to read. Two checks go with it. First, the prompt cache, the stored prefix that later calls reuse, restarts at the cleared point on every clear, so each clear should remove enough at once to be worth that restart. Second, cleared content may have been needed, so test the model's recall on an eval, a test run on the application's own workload.